**Incident review: missing rows in an overnight tagging job**

*Background.* Our product tags support tickets with Claude. Some customers pay for their usage through Linked billing, the Claude Platform OAuth beta feature that charges a request to the customer's own Claude organization. The `billing_policy` field on a request carries the choice of payer.

*What happened.* We moved the overnight backlog from the Messages API to Message Batches. The batch held 2,000 requests, and 140 of them were still marked for a linked customer to pay. The next morning, 1,860 tickets had tags and 140 didn't.

*Cause.* Message Batches can't charge a linked customer. Each of the 140 marked requests was refused individually and came back as `errored` with an `invalid_request_error`. The batch as a whole didn't fail, and its other requests ran as usual, so an alert that watched only for whole-batch failure stayed silent.

*Financial effect.* Nobody paid for the refused requests. No customer needed a refund, and our organization wasn't charged for them either. The 1,860 requests that ran were billed to us in the normal way.

*Fix.* Every request in a batch now goes out as one that we pay for. Two forms achieve this: setting `bill_to` to `self`, or leaving `billing_policy` out. We chose to leave the field out and resubmitted the 140 tickets.

*Follow-up.* Monitoring now counts `errored` results within each batch. We also confirmed that Anthropic hasn't limited our organization to billing customers, because an organization under that limit can't use Message Batches at all.